Amateur astronomers plan observing nights with an assistant that searches the web for comet positions and moon phases. Its developer wants Claude to stop receiving stale search results in long chats. She has sketched a second message list, a trimmed "what Claude sees" copy that would be updated next to the real transcript.

She can drop that design. Context editing, a beta feature of the Claude API, clears old content on the server before the prompt reaches Claude. Her app stores the complete, unmodified history and sends all of it on every request, so no edited version exists on her side to reconcile. In Python, with `full_history` as the untouched transcript:

```python
response = client.beta.messages.create(
    model="claude-opus-5-6",
    max_tokens=4096,
    messages=full_history,
    tools=[{"type": "web_search_20250305", "name": "web_search"}],
    betas=["context-management-2025-06-27"],
    context_management={"edits": [{"type": "clear_tool_uses_20250919"}]},
)
```

The `clear_tool_uses_20250919` edit clears the oldest tool results once the context passes its threshold.